The request-response logging service in Agent Platform captures prompts and completions for Claude Models on Google Cloud (Google managed). Enabling it grants no access to your content to either Google or Anthropic. That sets it apart from data sharing, the separate setting that gives Anthropic access to your Claude Opus 5.6 prompts and responses. Anthropic's recommendation is to retain the most recent 30 days of logs at a minimum, since they help you understand your activity and investigate possible misuse.